The Zoom Team Chat API and the Zoom Chatbot API can both be used inside one application, according to the API Selection Guide in the team-chat skill of the partner-built Zoom plugin for Claude (GitHub repository anthropics/knowledge-work-plugins). The Team Chat API sends messages as an authenticated user, and the Chatbot API sends messages as a bot. The guide lists "I can only use one API per app" among its common misconceptions and corrects it: "You can use both APIs in the same application."